The verification code card appears when Claude has found a two-step verification code during a browser task. It displays the found code along with three buttons: Dismiss, Type it instead, and Fill in. Anthropic's December 18, 2026 changelog notes that Claude can see the codes it finds, so a user can type a code personally whenever they would rather do that than have Claude fill it.